**Q: We run Sonnet on Bedrock through an inference profile ARN. After updating Claude Code, the system prompt seems shorter. Is something broken?**

Nothing is broken; this was a deliberate change in Claude Code 2.1.312 (October 27, 2026). On Bedrock, Vertex, Foundry and Mantle, Claude Code switched to its shorter system prompt whenever it doesn't recognize the model name. Inference profile ARNs and custom deployment names both fall into that group, and the change applied even where Sonnet or Haiku sits behind the name. What decides it is whether the name is recognized, so your ARN qualifies. To hold on to the full prompt, set this variable:

```bash
export CLAUDE_CODE_SIMPLE_SYSTEM_PROMPT=0
```

With the value `0`, Claude Code keeps the full system prompt for those unrecognized names.